# Checklist: does your Compliance API integration assume every project is classic?

Integrations for Claude Enterprise that were designed around classic projects, which bundle chats, also receive projects from the new projects experience. There, Claude coordinates related work inside one ongoing conversation and starts a thread for every task. The project endpoints mix both kinds in a single list with identical fields, so nothing in the response shape warns you. Audit these assumptions.

1. **"Project IDs start with `claude_proj_`."** That holds for classic projects only; the newer kind starts with `chan_`. Remove prefix validation and store IDs as opaque strings. To tell the kinds apart, read `is_coordinated`: `true` means the new experience and `false` means classic. Either ID form works on the chat, file and project endpoints that read a project by ID.

2. **"`chats_count` is a number of chats."** When `is_coordinated` is `true`, the project contains remote sessions (where Claude runs the work) rather than chats. The field then counts sessions, and the count stops at 5,000. Label the figure accordingly in reports.

3. **"A file ID is stable."** In the new experience, saving a file assigns it a new ID and retires the old one.

4. **"404 on a file means it was removed."** A retired ID returns 404 even though the file is still there. Before recording a file as missing, call List project attachments again and pick up its current ID.

5. **"Deleted projects stay visible."** A classic project deleted by a user remains in the list with `deleted_at` set. After a user deletes a project in the new experience, the API no longer returns the project or its files, and the project's sessions are deleted along with it. Logic that waits for `deleted_at` will not see such a deletion.